A front-end developer switched her Claude Code prompt to vim-style editing last week. While typing, she presses Escape and expects a cancel. Nothing is cancelled, and the next letters she presses act as editing commands.

This is how vim mode in Claude Code is meant to work. Vim mode, enabled through the Editor mode setting in `/config`, has an INSERT mode for typing text and a NORMAL mode for vim commands. In vim mode, the Escape key switches from INSERT to NORMAL. It does not trigger `chat:cancel`, the cancel action for the chat input.

The behavior follows from the split between two independent systems. Vim mode handles input at the text level, including cursor movement, modes and motions, while keybindings handle component-level actions. She should read Escape in vim mode as a mode switch and not count on it to fire `chat:cancel`.